**Holding the schedule while you test by hand**

While investigating a scheduled agent on Claude Managed Agents (beta), you might want the schedule held but the ability to trigger a run yourself intact. Archiving the deployment does not fit, because the schedule would be over permanently. Archiving the agent would leave its running sessions going. Sessions underway also carry on whichever deployment operation you choose, so they need separate handling. The operation that suspends scheduled runs and still permits manual ones is pausing the deployment.